**Team scoping on the Linear API key for Claude Tag**

Team scoping is a restriction placed on a Linear personal API key, limiting it to specific Linear teams. For the key that Claude Tag's Linear connector uses, the admin should set this scope at the time the key is created. It matters because Linear itself is the only place to limit which projects Claude can write to.